`user.tool_confirmation` events, like `user.custom_tool_result` events, can be seen twice in a Claude Managed Agents (beta) multiagent session: once on the primary thread (the session-level event stream) and once on the session thread of the subagent that made the call. The two copies can have different `id` values, so comparing `id` can miss the match. Compare `type` together with `tool_use_id` for a confirmation, or `type` together with `custom_tool_use_id` for a custom tool result.